# Review comments on a pull request that adds Claude API user profiles to a support chatbot

The change under review creates Claude API user profiles for a mobile app whose users talk to a Claude-powered support chatbot. A user profile lets Anthropic tell one end customer's traffic apart from the rest.

**Comment 1: who gets a profile.** The patch creates one profile for the whole chatbot. Please change this. End customers are the customers who use Claude through our product, and here those are the app's users. A gateway that resells API access would likewise treat its developers as end customers. Setup calls for a user profile for each end customer, so a single shared profile doesn't separate them from one another.

**Comment 2: the ticket blocking on names.** A linked ticket says we can't merge until users' names and email addresses are exported. That dependency can be removed. We don't have to give Anthropic identifying information about end customers to create user profiles or to use them.

**Comment 3: which value to send.** The request builder attaches our internal account number. Anthropic gives each profile its own opaque ID at creation, and that ID holds none of the details we provide. Store it against the account and send it instead.

**Comment 4: coverage.** Only the first message of a conversation includes the ID. It belongs on every request made for that end customer, so follow-up turns need it too.

**Comment 5: verification.** The description ends at deployment. Add a follow-up task to check that end customers' requests carry a user profile ID, which is the second step of setup.